Planning to script workspace setup or encryption-key registration for Claude Models on Google Cloud (Anthropic managed)? The Admin API, Anthropic's interface for organization management, leaves out most of its endpoints on this platform. An administrator who needs to manage a workspace, or to register, verify and attach a CMEK (customer-managed encryption key), does the work in the Claude Console.